**Q: Our security team wants a firewall rule admitting only Anthropic's span traffic to our collector. We're on Claude Platform on AWS. What do I give them?**

Give them a request header to check instead of an address list. On Claude Platform on AWS, the IP addresses that OpenTelemetry span deliveries come from can change, so an IP allowlist can start blocking deliveries. Configure the credential as a header on the destination, which holds your OTLP endpoint and its authentication, and have the endpoint verify it. An example is `authorization: Bearer YOUR_OBSERVABILITY_API_KEY`.

For spotting the traffic in logs, every delivery request from the Claude API carries `User-Agent: Claude-Platform`. That value labels the requests, while the authentication belongs in the header that you set on the destination.